In a regular compaction loop on the Claude API, the application waits for the summary response before it sends the next turn. That wait can be removed: send the summary request, go on answering turns on the complete history, and substitute the returned block later, when it shows up. Nothing else has to be redesigned, because the request, the block it returns, continuing from the summary and error handling work as they do in the loop. This variant, currently in beta, is called background compaction, or async compaction.